The Ralph Loop plugin for Claude Code documents a workaround for its Stop hook failing on Windows, which happens when `bash` resolves to WSL bash instead of Git Bash. Its README says to edit `hooks/hooks.json` in the cached copy of the plugin so that the hook uses Git Bash explicitly:

```json
"command": "\"C:/Program Files/Git/bin/bash.exe\" ${CLAUDE_PLUGIN_ROOT}/hooks/stop-hook.sh"
```

The entry names the Git Bash executable by its full path and passes it the hook script.